**Cleaning up after a week of crashes**

Hana, a translator, had Claude Desktop on third-party (3P) crash several times while she was working on a long manuscript. The app is stable again, and she wants to remove whatever the crashes left on her computer without touching her conversations.

A crash can leave two kinds of files in the application-data directory, the folder where the app stores its data: crash dumps and unsent crash reports. A dump isn't encrypted and can hold conversation text or a credential. Hana clears them in this order:

1. Quit Claude Desktop.
2. Delete `sentry/queue/`, which holds the unsent crash reports.
3. Delete the `.dmp` files under `Crashpad/`, `Crashpad-local/`, and `Crashpad-log/`.

Her conversation history lives in a different folder, `local-agent-mode-sessions/`, which these steps leave alone.